**Q: When I use the `anthropic_beta_vault_credentials` data source in Terraform, I assume I have to put the Managed Agents beta value into `betas` myself or it won't be sent. Correct?**

No, that value goes out automatically. The `anthropic_beta_vault_credentials` data source in the Anthropic Terraform provider (`anthropics/anthropic`, public beta) always sends `managed-agents-2026-04-01` in the `anthropic-beta` header. Its `betas` argument is optional and takes a List of String. Anything you list there is added to the header on top of two things: `managed-agents-2026-04-01` and whatever the provider's own `betas` setting contains. If you need no further beta values, leave `betas` out and supply only the required `vault_id`.